Support for `eager_input_streaming` covers all models on six platforms: the Claude API, Claude Platform on AWS, Claude Models on Google Cloud (Anthropic managed), Amazon Bedrock, Vertex AI and Microsoft Foundry. The field goes on a tool definition and turns off server-side buffering of that tool's input, so fragments stream as they are generated. One exception concerns older Amazon Bedrock deployments (Opus 4.5 / 4.6, Sonnet 4.0 / 4.5, Haiku 4.5), which have returned a 400 on the field. If such a deployment does, remove the field there.

```json
{
  "name": "save_note",
  "description": "Call this when the user asks to store a note",
  "eager_input_streaming": true,
  "input_schema": {
    "type": "object",
    "properties": {"text": {"type": "string", "description": "Full note text"}},
    "required": ["text"]
  }
}
```